`client.beta.organization.users.sign_out()` is the Python SDK method for the Admin API's member sign-out, `POST /v1/organizations/users/{user_id}/sign_out`, which is in beta for Claude Enterprise organizations. One call ends three things: every sign-in session on the person's account across browsers and devices, every trusted device, and the OAuth tokens issued for this organization. A trusted device is a browser, computer, or phone registered as trusted for sensitive actions, and the person has to register each one again. Content already stored on a device is not deleted.

```python
client = anthropic.Anthropic()

user = client.beta.organization.users.sign_out("user_01AbCdEfGhIjKlMnOpQrSt")
```